**MCP 2.0 support in Claude**

MCP 2.0 is the common name for the MCP spec that Anthropic called the latest on September 25, 2026, in its post "Build plugins for Claude." The spec includes a stateless core. Anthropic stated in that post that Claude supports it. MCP connectors are one of the two things that plugins for Claude package, the other being Agent Skills.